Is the more expensive cache the faster one? On the Claude API it is not, and it is not slower either. Someone who caches a long manual in the prompt will generally see improved time-to-first-token (the wait for a response to begin) whichever duration is chosen. With respect to latency, the 5-minute prompt cache and the 1-hour prompt cache (`"ttl": "1h"` in `cache_control`) behave the same.